**UNC paths in shell commands: Manual mode on Windows (Claude Code)**

A UNC path is a Windows network path such as `\\server\share\file`. In Claude Code's Manual mode on Windows, a Bash or PowerShell command whose arguments include a UNC path still prompts for permission, even when the command is read-only. Shell commands have their own check for this. It is separate from the network-path check that Claude Code applies to file-reading tools such as Read, Grep, and Glob.